**Q: We already have our own house demand letters. Will /demand-draft in Anthropic's claude-for-legal repo follow those, or impose its own format?**

It follows yours if you have listed one. The /demand-draft skill in the litigation-legal plugin starts template selection by checking the seed-doc table under Demand-letter practice in `~/.claude/plugins/config/claude-for-legal/litigation-legal/CLAUDE.md`, looking for the demand type recorded in the intake. A seed doc is the document provided in that table for a given type of demand. When one exists, the skill tells Claude to read it and match its structure, tone, signature block, privilege markings and typical section ordering. In the skill's words, "The seed doc is the template." The built-in skeletons apply only when no seed doc is provided for that demand type.